To pick a Haiku model while running Claude Code on a third-party cloud, a user opens the model picker with the `/model` command. On Bedrock, Vertex and Foundry, that picker gained a new entry in the 2.1.339 release of Claude Code. The model that Anthropic added there for those three providers was Haiku 5.5.